`redacted_thinking` blocks come out together with `thinking` blocks when you clean a turn kept after your own summary, a cut or a threshold-compaction pause. Every other block stays. The alternative on the Claude API is to set `prefix_mismatch_behavior: "drop_block"` (beta header `thinking-binding-controls-2026-08-01`) on each request containing those turns. With either method, a model with preserved thinking such as Claude Fable 5.1 reads the turns without that thinking, and output tokens can increase. In Python, where `reply` is the response of the kept turn:

```python
kept = {
    "role": "assistant",
    "content": [b for b in reply.content if b.type not in ("thinking", "redacted_thinking")],
}
```